**Why would users have to approve the AWS profile name our bootstrap server sends to Claude Desktop? We didn't see that when we set it through MDM.**

The key is marked "consent required". In Claude Desktop on 3P, that label covers `inferenceBedrockSsoRoleName`, `inferenceBedrockProfile`, `inferenceBedrockAwsDir` and `inferenceBedrockAwsCliPath`. A value for one of these keys that a bootstrap server delivers applies only after the user approves it, unless machine-scoped device management set that server's address. The `trustBootstrapDelivery` key overrides that default.

Your MDM experience was expected behavior. A value set in an MDM profile, the local configuration file or the Enterprise Admin Console needs no approval from the user.